Between 35 and 45 line items is the size Claude is told to aim for when it builds the balance sheet of an equity research model. Those rows are laid out across four historical years marked with an A for actual (2021A-2024A) and five projected years marked with an E for estimate (2025E-2029E). This instruction comes from Step 6, "Build Balance Sheet," of the Financial Modeling workflow, which is Task 2 of the initiating-coverage skill in the equity-research plugin of Anthropic's anthropics/financial-services repository on GitHub.